Filing taxes or reporting capital gains from TRES Finance data calls for realized gains on each transaction and totals for each year. Both are in one report: the per-transaction gains and, on the Summary Per Year tab, the annual figures of Realized Gains & Losses (`EXTENDED_RAW_TRANSACTIONS`). Lot-level detail is a separate matter, and Cost Breakdown is added when an auditor needs it. The recommendation is made by tres-report-advisor, a skill in the TRES Finance plugin for Claude Code.